**The appended assistant message in three fallback credit errors**

The appended assistant message, the refusal's partial response added to a retry, is behind three errors in Claude's fallback credit beta (`fallback-credit-2026-07-01`):

- The error for requests with `output_format` set, raised when the request used `output_config.format`.
- The error for a forced `tool_choice`, raised when it is `any` or `tool`.
- The body-mismatch error, when the partial response doesn't match or isn't accepted.

All three are fixed by resending the request without that message, still with the token. The exception is a request where server tools ran alongside an output format or forced tool: its token can't be redeemed.